"When exactly may I stop listening?" asks a developer whose greenhouse-monitoring service has an agent analyze sensor logs each morning. She wants a rule short enough to put in a code comment above her TypeScript event loop.

For a Claude Managed Agents event stream, the rule has two exits:

1. A `session.status_terminated` event arrives.
2. A `session.status_idle` event arrives and its `stop_reason.type` is anything except `requires_action`, the value meaning that the agent is waiting on the client.

The second exit includes `budget_reached`, which reports that the session hit its spend cap and paused. Only a budget update can resume such a session, so a loop that keeps listening without one gains nothing. Her client should break on `budget_reached` unless it intends to change or remove the session's `budget`. An idle event with `requires_action` is the one to handle and keep listening through.